"Here are entries from your knowledge base:" is the lead-in sentence that precedes the `<kb>` tags in Anthropic's IT support example of retrieval. It tells Claude that the reference material follows immediately in the user message. The role statement comes before it and the response format comes after the entries, all within that one user prompt. The opening looks like this, with the entries shortened:

```text
You're our IT Support AI that draws on knowledge base data. Here are entries from your knowledge base:

<kb>
  <entry>...</entry>
  <entry>...</entry>
</kb>
```